After the background tuning of his release-notes skill finishes, a game developer finds that one candidate wording scored highest on the prompts used for practice while a different one was picked. He asks why.

The choice comes from `scripts.run_loop`, the description optimizer in the skill-creator skill in Anthropic's claude-plugins-official GitHub repository. The script divides the eval queries into a 60% train portion and a 40% held-out test portion. When it is done, it opens an HTML report in the browser showing the results per iteration and returns JSON containing `best_description`. That value is selected by test score rather than train score, to avoid overfitting. Skill-creator then has Claude take `best_description` from the JSON output, update the skill's SKILL.md frontmatter, show the user the before and after, and report the scores.